**`/loop` wakeups and scheduled tasks after a cloud container restart**

A pending `/loop` wakeup or scheduled task in a Claude Code cloud session can be lost when the container restarts. Version 2.1.290 had included a fix for sessions staying asleep in that situation. Claude Code 2.1.293, released October 7, 2026, reverted that fix. After the revert, Claude was no longer told about the lost wakeup or task, and the session stayed asleep.